An integration test for a bike repair advice bot should prove that a call really ran in the location it asked for. So far the test only checks the outgoing arguments, which shows what was requested and nothing more.

The Claude Messages API reports the outcome itself. Each response's `usage` object carries an `inference_geo` field that indicates where model inference actually ran, beside the token counts:

```json
{
  "usage": {
    "input_tokens": 25,
    "output_tokens": 150,
    "inference_geo": "us"
  }
}
```

With the Python SDK, the test reads it as `response.usage.inference_geo`:

```python
client = anthropic.Anthropic()

response = client.messages.create(
    model="claude-opus-5-6",
    max_tokens=1024,
    inference_geo="us",
    messages=[{"role": "user", "content": "Why does my chain skip?"}],
)
assert response.usage.inference_geo == "us"
```

The request parameter of the same name needs a Claude 4.6 or later model, such as `claude-opus-5-6`; earlier models return a 400 error.